`HttpRequest.builder()` starts a hand-built request in the Claude API Java SDK. In the release for API version `2026-10-21`, the chain has to include a `baseUrl` call ahead of `build()`, and omitting it causes an `IllegalStateException`. This example creates a GET request whose base URL is `https://api.anthropic.com`:

```java
HttpRequest request = HttpRequest.builder()
    .method(HttpMethod.GET)
    .baseUrl("https://api.anthropic.com")
    .build();
```